**Q: I'd like live captions on screen, but I only want to store finished sentences from a Zoom meeting. How does RTMS let me separate the two?**

Check `is_final`. The Zoom plugin in Anthropic's knowledge-work-plugins repository has a transcript example for Zoom RTMS (Realtime Media Streams) that uses Zoom's built-in transcript stream, where messages carry `text`, `speaker_id`, `timestamp` and `is_final`. When `is_final` is true, the example saves the segment and optionally analyzes it with AI, for example to extract action items. Otherwise the segment is partial and updates the live caption in real time.

```javascript
function processTranscript(message) {
  const { text, speaker_id, timestamp, is_final } = message;

  if (is_final) {
    saveTranscript({
      speaker: speaker_id,
      text: text,
      timestamp: timestamp
    });
    analyzeWithAI(text);
  } else {
    updateLiveCaption(text);
  }
}
```